**My manager says adding token logging to our Claude API app isn't a cost optimization because it saves nothing by itself. Should it go on the list anyway?**

Yes. Logging `response.usage` per request counts as a free win, meaning a change that costs no output quality, and it belongs among the changes you ship. Its value is in what it unlocks: a representative day of logs turns cache hit rate, the input/output split and thinking spend into measurements at zero API cost. You don't have to halt the cost work while waiting for data. Until logs exist, build the profile as an estimate from the request-building code: the size of the system prompt and tool schemas, loop depth, `max_tokens`, model and effort, and existing `cache_control` breakpoints.